**Q: Just installed Claude Code and have three wishes: replies in Portuguese, a different tone, and shorter lines, because text stretches right across my ultrawide terminal. Possible?**

Each wish has its own setting. `language` has Claude respond in a language other than English. `outputStyle` applies an output style, which changes Claude's role, tone, and output format. `maxProseWidth` caps how wide the prose in Claude's responses runs in a wide terminal, which deals with the long lines.

All three keys can go in any Claude Code settings file. For personal preferences like these, there is the user file, `~/.claude/settings.json`. The project file `.claude/settings.json`, the local file `.claude/settings.local.json`, and managed settings accept them too.